A career counselor is meeting with a sales professional who assumes that building internal software is closed to anyone who never learned to program. She wants one real, dated example that suggests otherwise.

Anthropic's article "How one Anthropic seller rebuilt his team's workflows with Claude Code," dated June 5, 2026, provides one. It profiles Jared Sires, who joined Anthropic in 2024. Before joining, he had never written a line of code or opened a terminal, and his job was startup account executive. By the time of the article he was a GTM (go-to-market) product manager, and Anthropic's Sales team was using tools he had built with Claude Code. Sires called the shift in his career "the most empowering thing I've ever experienced." The piece lists Claude Code and Claude Cowork as its products.